**A saved telemetry address and the tighter validation on save**

A telemetry address stored in Claude for Government before release 2026.09.11.1 was left as it was, but the next change an admin saves is subject to tighter validation of the host name. The release labeled this change as breaking. It concerns one setting on the Config page, **Telemetry endpoint**, and the check runs when that setting is saved.